`status` is an optional query parameter on `GET /v1/deployments`, the Claude API endpoint that lists Managed Agents (beta) deployments. It accepts `active` or `paused` and filters the list to deployments with that status. Leaving it out returns both kinds. Archived deployments are requested with `include_archived` instead, and `status` cannot be combined with that parameter.

```bash
curl "https://api.anthropic.com/v1/deployments?status=paused" \
    -H 'anthropic-version: 2026-10-21' \
    -H 'anthropic-beta: managed-agents-2026-04-01' \
    -H "Authorization: Bearer $ANTHROPIC_API_KEY"
```